# Self-test: four MCP tunnel upgrade scenarios in Claude Enterprise

**1. The cosign verification script prints `Verified` for the chart, prints nothing more, and exits. Can the chart be deployed?**

No. The script checks `charts/tunnel`, `images/tunnel-gateway` and `images/tunnel-client` in turn, running `cosign verify` and then `cosign verify-attestation --type slsaprovenance1` on each digest. A `Verified` line appears only when both pass, and `|| exit 1` ends the loop at the first failure. Here the gateway image failed and the client image was never checked. Any count below three means the release isn't deployed.

**2. A Docker Compose install uses images to which the team added a forward proxy's CA. Should `.env` get the release's published digests?**

Not for those images. Rebuild them on the new release and pin the digests of the rebuilt images. A pinned image then stays as it is in `PROXY_IMAGE` or `TUNNEL_CLIENT_IMAGE`. Only an image that wasn't rebuilt and pinned gets the new release's digest.

**3. A tunnel's page in Organization settings > Tunnels shows a Beta token. Which upgrade applies?**

That depends on the installed release. A `3.0.0-alpha` chart follows the alpha-release upgrade. Release 3.0.0 or later that came from alpha follows the ordinary upgrade, the same path as a tunnel whose page shows **Connect tokens** with no **Beta** badge or **Beta token**. Either way, a Beta token means the research-preview upgrade checks come first.

**4. A team runs two installs of the tunnel stack and has applied the new release to one. What remains?**

That install still needs its final step, a test with a tool call. The second install needs the upgrade steps as well, because they apply to each install.